Keeping large analysis jobs fast and affordable is the reason one Claude marketplace listing gives for moving bulk work out of Claude's context window, meaning the material Claude holds in view in a chat. Under this division of labor, Claude states the task once and the data platform repeats it on each record in the dataset. The platform doing that repeated work is the Rippit plugin, and the speed and cost claim comes from its listing.